An internal wiki at a catering company claims that all Anthropic use of its encryption key passes through storage. The engineer who maintains a Claude-based menu-costing tool there wants to confirm the sentence before signing off on it.

The sentence needs one exception. In the Enterprise Frontier Safeguards (EFS) CloudFormation template for a customer-held Amazon S3 bucket, the verify, transcripts and review roles each have this statement:

```yaml
- Sid: EncryptAndDecryptThroughS3
  Effect: Allow
  Action: ["kms:GenerateDataKey", "kms:Decrypt"]
  Resource: {"Fn::GetAtt": [RetentionKey, Arn]}
  Condition:
    StringEquals:
      kms:ViaService: {"Fn::Sub": "s3.${AWS::Region}.${AWS::URLSuffix}"}
```

Those two actions on `RetentionKey`, the stack's KMS key, are allowed only by way of S3 in the stack's region. The verify role, used for "Test setup" and later checks, has one more grant: `kms:DescribeKey` on the same key, in a statement called `DescribeBucketKey` that carries no `kms:ViaService` condition.